**Why use Claude when OCR already exists?**

*We've run traditional OCR (optical character recognition) for years. Isn't sending an image to Claude just the same thing with a different engine?*

Not quite. Claude's advantage over traditional OCR systems is its reasoning, which lets you say exactly which part of an image you want transcribed. The Claude Cookbook recipe "How to transcribe documents with Claude", whose notebook sets its model to `claude-opus-5-5`, shows this with a Stack Overflow screenshot. The prompt was "Transcribe the code in the answer. Only output the code." Claude's recorded reply contained just the code from the answer and left out the rest of the page. You select the content by describing it in plain language.